# Annotated listing: the `tunnel-client` service of a Claude Enterprise MCP tunnel

In a Docker Compose deployment of an MCP tunnel for Claude Enterprise, the tunnel client connects with the tunnel's connect token and works alongside the stack's proxy, `mcp-proxy`. Its reference definition follows, where `*hardening` refers to the settings shared by all services.

```yaml
  tunnel-client:
    <<: *hardening
    image: ${TUNNEL_CLIENT_IMAGE:?}
    command: ["connect", "--config=/etc/tunnel-client/config.yaml"]
    environment:
      TUNNEL_ID: ${TUNNEL_ID:?}
    depends_on:
      mcp-proxy: {condition: service_started, restart: true}
    volumes:
      - {type: bind, source: ./config/tunnel-client.yaml, target: /etc/tunnel-client/config.yaml, read_only: true, bind: {create_host_path: false}}
      - {type: bind, source: ./data/connect-token, target: /etc/tunnel-client/connect-token, read_only: true, bind: {create_host_path: false}}
    restart: unless-stopped
    stop_grace_period: 70s
```

**`image` and `command`.** The image comes from `TUNNEL_CLIENT_IMAGE` in `.env`, and the container runs `connect` against its config file.

**`environment`.** `TUNNEL_ID` is the only entry by default. On a network with a forward proxy, a line such as `HTTPS_PROXY: http://proxy.example.corp:3128` joins it under this same key. The `setup` service needs that line too, under an `environment` key that you add, unless you deleted `setup` to use your own server certificate.

**`depends_on`.** This entry ties the client to the proxy in two ways. Compose stops the client first and the proxy afterward, and it restarts the client along with the proxy.

**`volumes`.** Two files are bound read-only: the client config and the connect token.

**`stop_grace_period`.** The 70s value is longer than `drain_timeout` in the client config, which the reference sets to 60s. `mcp-proxy` follows the same pattern with 35s, longer than its `shutdown_timeout` of 30s.